# How to upload a Skill to the Claude API with curl

A Skill is created on the Claude API through the Create Skill endpoint, which appears in the beta part of the API reference. The call is a `POST` to `/v1/skills`.

**1. Arrange the files.** Put everything that belongs to the Skill under one top-level directory. That directory must have a `SKILL.md` file at its root.

**2. Send the files as a form.** The request body is form-data, so the content type is `multipart/form-data`. The upload goes in the `files[]` parameter, which is an array of files.

```bash
curl https://api.anthropic.com/v1/skills \
    -H 'Content-Type: multipart/form-data' \
    -H 'anthropic-version: 2026-10-21' \
    -H "Authorization: Bearer $ANTHROPIC_API_KEY" \
    -F 'files[]=@/path/to/file'
```

The API key comes from the `ANTHROPIC_API_KEY` environment variable and travels as a bearer token. Replace `/path/to/file` with your own path.

**3. Read the response.** A successful request returns HTTP 200 and a `BetaSkill` object, which describes the new Skill:

```json
{
  "id": "skill_01JAbcdefghijklmnopqrstuvw",
  "created_at": "2024-10-30T23:58:27.427722Z",
  "display_name": "display_name",
  "latest_version_id": "latest_version_id",
  "source": {
    "type": "custom"
  },
  "type": "skill",
  "updated_at": "2024-10-30T23:58:27.427722Z"
}
```

Seven fields come back: `type`, `id`, `created_at`, `updated_at`, `display_name`, `latest_version_id` and `source`. For a Skill, `type` is always the string `"skill"`. The two time fields, `created_at` and `updated_at`, are ISO 8601 timestamps that record when the Skill was created and when it was last updated.